URL and event types are the two fields you fill in when registering a Claude Managed Agents webhook endpoint in the Console. The URL must use HTTPS on port 443 and have a publicly resolvable hostname. Event types are chosen per `data.type`, the payload field that names the kind of event, for example `session.status_idled`. An endpoint receives only the types to which it is subscribed.